**Q: Years ago I wrote agents that scanned the model's text for a word like "DONE" to decide when to quit. What's the equivalent with the Claude API?**

No text parsing is needed. Every response has a `stop_reason` field, and the value `"tool_use"` means Claude is waiting for a tool result. A hand-written agentic loop in Python uses that field directly as its condition:

```python
while response.stop_reason == "tool_use":
    # run the requested tool or tools
    # append the results to the conversation history
    # call client.messages.create again and reassign response
    ...
```

Each trip through the body does those three jobs: execute what was requested, record the results in the history, and ask Claude to carry on. As soon as `stop_reason` holds any other value, such as `"end_turn"`, the condition fails and the loop exits.